Output on one packaging line fell overnight, and the shift supervisor has to explain why at the morning meeting. He is no database specialist and would rather ask his questions in ordinary sentences.

The IronFlock connector for Claude covers this kind of investigation in three ways, according to its marketplace listing. It lets him explore industrial projects, connected machines and IoT (Internet of Things) devices, so he can find the equipment involved. It lets him analyze machine telemetry (the readings machines report), production data and operational KPIs (key performance indicators) using natural language. And it lets him query project databases, investigate anomalies and identify operational issues.

He could begin by asking Claude which machines belong to the project, then ask about the night's production figures, then look into any anomaly. An IronFlock account and API key are required.